**ID prefixes issued by the Claude Tag API**

The Claude Tag API (beta, Claude Enterprise organizations only) marks each `id` it issues with a prefix for the resource kind.

| Prefix | Resource | Path placeholder |
| --- | --- | --- |
| `slch_` | Channel | |
| `slws_` | Slack workspace | |
| `capp_` | Bundle | `{bundle_id}` |
| `btgt_` | Bundle target | `{target_id}` |
| `apc_` | Bundle credential | `{credential_id}` |
| `apr_` | Domain entry | `{domain_id}` |

The `slch_` and `slws_` values are the API's IDs for a channel and a workspace, which differ from Slack's own IDs.